Two releases are on Lucía's list at a publishing company. One is a minor fix to the article API. The other updates an older data-holding app that breaks if two versions run at once.

The example Kubernetes Operations skill, found in the enterprise-devops sample of plugin-dev's advanced plugin example in anthropics/claude-plugins-official, gives a strategy for each. It describes RollingUpdate as the default strategy, a gradual replacement meant for standard deployments and minor updates. That fits the API fix:

```yaml
strategy:
  type: RollingUpdate
  rollingUpdate:
    maxSurge: 1
    maxUnavailable: 0
```

Recreate stops all pods and then creates new ones. The skill recommends it for stateful apps that can't run multiple versions, which describes Lucía's second release:

```yaml
strategy:
  type: Recreate
```